**Decision Guide: Triage for a Zoom Video SDK Web App**

This guide follows the Video SDK Web preflight runbook in the Zoom plugin for Claude.

**Is this the right product?** The runbook's first check is that the app is a Zoom Video SDK custom session flow for Web, not a Meeting SDK integration. Session events, not meeting semantics, should drive the UI and state. If the app runs on a wrapper platform, JS/native bridge synchronization also has to be checked.

**Do the quick probes pass?** The runbook lists three short tests:

1. Token issuance and the join flow succeed once, end-to-end.
2. Audio/video publish-subscribe operations complete with the callbacks that are expected.
3. Leaving and rejoining works with no leaked listener or stream state.

**What is the symptom?** The runbook's fast decision tree maps three symptoms to causes.

| Symptom | Cause it points to |
|---|---|
| The join fails immediately | An invalid or expired token, or a session field mismatch |
| Media state is stuck | A listener binding/order issue, or a permission/device problem |
| Behavior is inconsistent after an update | A wrapper/native SDK version mismatch |

**Does the trouble involve a custom waiting room or the browser?** When participants are transferred from a waiting room to the main session, or when browser and CSP (Content Security Policy) edge cases appear, the runbook says to review `troubleshooting/common-issues.md` and look under the heading "Real-World Integration Pitfalls (Custom Waiting Room Flows)".